Reading two example snippets side by side, a developer at a solar-panel quoting company notices that one passes a plain ID when starting an AI run and the other passes a small hash. She wants to know which one is the mistake.

Neither is. In the Ruby SDK for Claude Managed Agents, `client.beta.sessions.create` accepts both ways of pointing to an existing agent. The short form passes the ID alone:

```ruby
session = client.beta.sessions.create(
  agent: agent.id,
  environment_id: environment.id
)
```

The typed hash form names the type, the ID and the version:

```ruby
session = client.beta.sessions.create(
  agent: {type: "agent", id: agent.id, version: agent.version},
  environment_id: environment.id
)
```

Agents are versioned: an update that changes an agent creates a new version, and the agent object is immutable per version. Only the hash form states a version in the call. In both cases the agent must already exist.